# What ends and what lasts: lifetimes in Claude Code 2.1.333

Three entries in Claude Code 2.1.333 (November 30, 2026) answer the same question for different audiences: how long does something keep running or stay valid?

## SDK sessions

Background commands, monitors and wakeups in an SDK session were given an end point. They end when two conditions hold together: the host is gone, and no subagent is running. A developer who does not want this can opt out with an environment variable:

```bash
CLAUDE_CODE_PRINT_BG_WAIT_CEILING_MS=0
```

The stream-json output gained `keep_alive` lines as part of this change.

## The self-hosted runner

Here the change concerns a `SessionEnd` hook that passes its time limit. On some Linux hosts, the background programs that the hook started are then ended too. Operators have two remedies: have the hook finish within its limit, or use the post-session hook instead.

## Mods

A mod is an extension that hooks Claude Code's events and makes calls on the `$` object. For mods the change extended a lifetime. A handle from `$.session.authorize()` for a saved claude.ai sign-in was improved to keep working after that sign-in refreshes.

## Summary

| Audience | Trigger | Result in 2.1.333 |
|---|---|---|
| SDK sessions | Host gone, no subagent running | Background commands, monitors and wakeups end |
| Self-hosted runner, some Linux hosts | `SessionEnd` hook passes its time limit | Background programs it started end |
| Mods | Saved claude.ai sign-in refreshes | The handle keeps working |